`MeetingServiceEventListener`, shown in the partner-built Zoom plugin's Meeting SDK Linux reference (anthropics/knowledge-work-plugins), implements `IMeetingServiceEvent` from `meeting_service_interface.h`. It holds three callbacks, for joined, ended and in-meeting, and picks one in `onMeetingStatusChanged`. The joined callback fires on `MEETING_STATUS_CONNECTING`, not on `MEETING_STATUS_INMEETING`.

```cpp
void onMeetingStatusChanged(MeetingStatus status, int iResult) override {
    if (status == MEETING_STATUS_CONNECTING) {
        if (onMeetingJoined) onMeetingJoined();
    }
    else if (status == MEETING_STATUS_INMEETING) {
        if (onInMeetingCallback) onInMeetingCallback();
    }
    else if (status == MEETING_STATUS_ENDED) {
        if (onMeetingEnded) onMeetingEnded();
    }
}
```